**Q: I'm bootstrapping my company and assumed the Anthropic Startups Program is meant for any new startup. Is that so?**

That isn't how Anthropic describes it. In *The Founder's Playbook: Building an AI-Native Startup*, the Anthropic Startups Program is listed as being for startups working with Anthropic's VC (venture capital) partners. For those startups, the program provides three things: free API credits, the highest tier of publicly available rate limits, and invitations to exclusive founder events and workshops. The playbook also lists two other forms of startup support: the Claude community, which has forums and community spaces for builders, and live learning resources such as conferences, webinars, livestreams and recordings.